**Abo Fles: matching model and effort to each subagent**

Abo Fles (ابو فليس) is a plugin listed in the Claude marketplace on claude.com. Its listing says that it picks the right Claude model and effort for every subagent, so that cheap jobs stop running on expensive settings. A subagent here is one of the agents that a task starts to handle part of the work.

The plugin makes two choices for each subagent. The first is the model, drawn from four names: haiku, sonnet, opus and fable. The second is the effort level, which runs from low to max. The component that makes both choices is called `abofles`, and it covers coding, design and marketing work. Among the fields named for it are software, UI/UX, graphic, video, motion, 3D and social work.

The listing sums up the division of labour in one line: "Haiku reads, Sonnet checks, Opus builds". That line describes how Abo Fles assigns jobs to model families, and it gives no version numbers. According to the same listing, each task ends with a receipt stated in real tokens and dollars.

Model selection is only part of the package. Abo Fles also includes four other things:

- specialist reviewers
- a question judge
- a git guard
- a work memo